**Revoked AWS sessions and Claude Tag**

Revoking the sessions of an AWS role that is connected through Claude Tag's federated agent access causes AWS to deny Claude's requests until Claude signs in again. Claude performs that new sign-in within about five minutes, provided AWS keeps answering its requests with 403. Consider a revocation as the cause when the role already holds the permission for the action and the calls are still refused.